**Q: We run Claude Code sessions in a self-hosted environment. My `command` hook ends by running plain `claude`. That works, so is anything wrong with it?**

Yes. Launching a PATH-resolved `claude` defeats version pinning. End the hook by `exec`-ing into `"$CLAUDE_RUNNER_CLAUDE_BIN"`, which is the runner's own binary.

Self-hosted environments, in public beta on Team and Enterprise plans, run Claude Code cloud sessions on your infrastructure through a runner process that you deploy. The `command` lifecycle hook runs after checkout every time a session starts or resumes, and it takes the place of the runner's built-in step of spawning the Claude Code child process. It receives the same environment variables as a wrapper script and hands off to the runner's binary the same way a wrapper does.